Before a wedding-planning agent books a caterer, the couple should get to say yes or no. The developer built a pop-up for this, but after a "yes" his code books the caterer and reports the outcome without telling the session about the decision.

Claude Managed Agents expects the decision first. When an `agent.custom_tool_use` event, the agent's request for one of his functions, has `evaluated_permission` of `"ask"`, the client obtains an answer and sends `user.tool_confirmation`. Only an approved call is then run and answered with `user.custom_tool_result`. He writes `approvedByUser` and `callTool` himself in this TypeScript SDK code:

```typescript
const approved = await approvedByUser(event.name, event.input);
await client.beta.sessions.events.send(session.id, {
  events: [{ type: "user.tool_confirmation", tool_use_id: event.id, result: approved ? "allow" : "deny" }],
});
if (approved) {
  await client.beta.sessions.events.send(session.id, {
    events: [{
      type: "user.custom_tool_result",
      custom_tool_use_id: event.id,
      content: [{ type: "text", text: await callTool(event.name, event.input) }],
    }],
  });
}
```

When nobody is watching the run, the answer is `deny`.